History matters when a company moves from using Enterprise Frontier Safeguards (EFS) itself to offering it to customers on Claude Platform. If the organization's EFS is, or at some point was, limited to the company's own use, setup shouldn't continue until someone at Anthropic confirms that offering it to customers is allowed. That confirmation comes from the company's Anthropic account team. Where none exists, the contact is the Anthropic sales team (claude.com/contact-sales).